A ski resort's developer closed her browser right after configuring a new workspace for the lift-ticket help desk, and now she can't recall whether her second storage choice was the right one. The workspace runs on Claude Models on Google Cloud (Anthropic managed) with Enterprise Frontier Safeguards (EFS), a beta feature that is turned on per workspace.

She can read the answer in the Claude Console. On the [Workspaces](https://platform.claude.com/settings/workspaces) page, she selects the workspace, finds **Data retention**, and looks at **Cases, transcripts**. That entry should show her own bucket.

Any other result stops the launch. If **Cases, transcripts** isn't there, or if it shows something other than her bucket, she contacts her Anthropic account team before the help desk sends real traffic to the workspace.